**Why do MCP Working Group charters have a table of who approves what?**

The table answers a specific complaint from the community: it was not always clear which decisions a Working Group (WG) could make by itself and which needed Core Maintainer approval. SEP-2149 (MCP Group Governance and Charter Template, created 2025-01-15, status Final) addresses that unclear-authority feedback by having each WG enumerate decision types and the approvals they require. WGs and community members can then see exactly what is decided autonomously and what needs escalation.

Interest Groups are exempt from the authority table because they produce recommendations rather than binding decisions.